**I have both `ANTHROPIC_API_KEY` and `ANTHROPIC_AUTH_TOKEN` exported. I figured `drop_block_probe.py` prefers the API key. Right?**

It's the other way round: with both variables set, only the token is sent. The script, which probes the Claude API's preserved-thinking check (the match between a thinking block's signature and the conversation before it, on models such as Claude Fable 5.2), authenticates against `/v1/messages` in one of two ways. `ANTHROPIC_API_KEY` goes out in the `x-api-key` header, and `ANTHROPIC_AUTH_TOKEN` goes out as a bearer token. If you want the run to use your test API key, unset `ANTHROPIC_AUTH_TOKEN` in that shell first, since the key is otherwise left off the request.